The scope `read:org_audit` gives an Enterprise Admin API key the widest read access in Claude Enterprise (claude.ai) user management. It is read-only and covers each `GET` endpoint for members, invites, groups, group members and custom roles. Two narrower alternatives exist in the Admin API: `read:members` serves member and invite reads and is also accepted by the custom-role endpoints, and `read:rbac_groups` serves group reads.